Tomás sells tickets for a regional theater through an app that sits idle most weeks and gets swamped on the morning a season goes on sale. He wants it at the theater's own web address, he wants capacity to follow demand, and he needs somewhere to keep orders.

All three needs appear in the listing for Control Plane, a plugin on the Claude marketplace. It says a user can give an app a custom domain, let it autoscale, and add a database. Five database choices are named: PostgreSQL, MySQL, MariaDB, MongoDB, and Redis. Autoscaling, where capacity adjusts automatically, addresses his on-sale mornings, while the custom domain gives the app the theater's own address. The plugin's tool list includes `create_domain` and `add_database`, and Tomás would pick one of those five databases for the orders.